**Unknown IDs in `workspace_ids[]`**

`workspace_ids[]`, the workspace filter of the beta Claude API endpoint `GET /v1/organizations/telemetry_destinations` (List Telemetry Destinations), matches only on IDs of workspaces that belong to the organization. An ID that isn't the ID of one of the organization's workspaces doesn't match any destination. The rule holds even for a destination whose `workspaces.type` is `all`, although such a destination covers the organization's own workspaces when their IDs are sent.